# Worked example: hardening an approval flow for a Managed Agents custom tool

A team runs a Claude Managed Agents session with a custom tool that its Python client executes through the `anthropic` SDK. Calls to the tool arrive as `agent.custom_tool_use` events with `evaluated_permission` set to `ask`, so a user must approve each one. The agent also runs scripts.

**Choosing the loop.** Users depend on the client and its calls need approval, so the team starts from the reference custom tool loop. Compared with a plain streaming loop, it copes with dropped streams, restarts, tool errors, failed sends, and interrupts that close a call before the tool begins. It handles calls side by side, so one open approval doesn't hold up the others, and it can reconnect because call state lives in the session's events.

**Spotting the hole.** An approval is just an event:

```python
{
    "type": "user.tool_confirmation",
    "tool_use_id": call.id,
    "result": "allow" if approved else "deny",
}
```

The loop treats the first processed one as final and doesn't care who sent it. A script able to use an API key, a Claude API access token or a self-hosted worker's cloud credentials could send `allow` for its own call. The team's first move is to take those out of the scripts' reach.

**Covering what remains.** Suppose one credential can't be moved. The team then changes two steps. After `approved_by_user` returns, the client stores the answer and only then sends the confirmation. Before executing an `ask` call, the client looks up that stored answer and proceeds only if it allows the call.